Refusal handling with the Claude Python SDK fits in one `if`/`else` after `client.messages.create(...)`. The refusal branch tolerates a missing `stop_details` and a null `explanation` by printing a default message. The other branch prints only `text` blocks.

```python
client = anthropic.Anthropic()

response = client.messages.create(
    model="claude-opus-5-6",
    max_tokens=1024,
    messages=[{"role": "user", "content": "How do I prevent buffer overflows in C?"}],
)

if response.stop_reason == "refusal":
    details = response.stop_details
    explanation = details.explanation if details else None
    print(explanation or "This request was declined.")
else:
    for block in response.content:
        if block.type == "text":
            print(block.text)
```